**How much text one `char_location` citation covers**

A `char_location` citation, the type the Claude API returns for plain text documents, can span a single sentence or several consecutive sentences. Plain text is chunked into sentences automatically, and nothing smaller than a sentence is cited. In the Claude Cookbook's PetWorld loyalty program example, which uses `claude-sonnet-5-5`, two of the three citations held one sentence each, while this one held two:

```json
{
  "type": "char_location",
  "cited_text": "PetWorld offers a loyalty program where customers earn 1 point for every dollar spent. Once you accumulate 100 points, you'll receive a $5 reward that can be used on your next purchase. ",
  "document_title": "Loyalty Program Details"
}
```